**Q: I thought the DrugBank plugin's clinical trial search in Claude only covered a few therapeutic areas. True?**

No. The DrugBank plugin for Claude lets you query trials across any therapeutic area, according to its Claude marketplace listing, which calls this capability tracking clinical pipelines. You can query by four attributes: phase, sponsor, recruitment status and intervention. The plugin draws on DrugBank's Biopharma OS, so an active Biopharma OS account is needed. These queries are read-only, and the `run_query` tool returns the results in structured form.